**Binding a tool's definition to its implementation in C#, Go and Java**

A tool has two halves: a definition that tells Claude what the tool is, and code to run once Claude asks for it. The beta tool runner, which automates the tool-calling loop in the Claude SDKs, wants both halves joined in one value. C# developers join them by setting the `Run` delegate of a `BetaRunnableTool`. Go developers give a handler function to `toolrunner.NewBetaToolFromJSONSchema`. Java developers attach a lambda to a `BetaRunnableTool`.